Before committing any credits, a production coordinator wants an up-to-date price for enlarging a 24-second video to 4K, with and without a higher frame rate, along with whatever details the service currently reports about the upscaler.

The QuickDesign command-line tool answers both questions. For its Topaz upscaling model, `topaz-video-upscale`, the QuickDesign skill gives three commands:

```bash
quickdesign cost topaz-video-upscale -d 24 -r 4k
quickdesign cost topaz-video-upscale -d 24 -r 4k --fps60
quickdesign video models | jq '.data[] | select(.slug=="topaz-video-upscale")'
```

The first returns the cost of the 4K upscale. The second adds `--fps60` to show the price at 60 frames per second. The third lists the video models and uses `jq` to keep only the entry whose slug is `topaz-video-upscale`, which gives the coordinator the model's live details.